Anthropic's deployment guide for financial services, introduced in the May 5, 2026 article "Deploying Claude across financial services," includes customer stories from four named companies: AIG, Commonwealth Bank of Australia, IG Group, and Moody's. The stories accompany the guide's product matrix, its 10 pre-built finance agent templates, and its three-phase adoption playbook.